Imagine a tool that lets its users choose among several Claude models, the legacy Claude Haiku 4.5 included, and shows what each choice can handle. The tool needs information about limits and capabilities in a form that software can fetch. For Claude Haiku 4.5, Claude Platform provides that programmatic lookup through the Models API.